A chief of staff asks an AI analytics agent how "the Q2 launch" performed and receives numbers for everything released that quarter, though she meant one product.

Anthropic's data team names the missing piece business context, calling it the layer most teams skip and the one it underrated the longest. Its June 3, 2026 article "How Anthropic enables self-service data analytics with Claude" says an agent that doesn't understand the business answers what the user asked but not what they meant. Such an agent won't know that "the Q2 launch" refers to a specific product, or that two teams define the same term differently.

Anthropic pipes in a company knowledge graph of indexed docs, roadmaps, decision logs and its organizational structure, so the agent can resolve ambient references and ask better clarifying questions.